An agricultural-sensor firm uses Claude Models on Google Cloud (Anthropic managed) to write crop reports for farmers. A new hire, who previously built a spending dashboard for a Claude Console organization, adds "get an Admin API key" as the first task in his plan for a similar dashboard.

That task doesn't belong in this plan. On Claude Models on Google Cloud (Anthropic managed), requests to the Usage and Cost Analytics API (beta) use the platform's own credentials. The same is true on Claude Platform on AWS.

The credentials he remembers belong to other setups. An Admin API credential is what a Claude Console organization sends, and a key with the `read:analytics` scope is what a Claude Enterprise organization sends. On these two cloud platforms, the platform's credentials take their place, so his first task is to arrange those for the dashboard.